Anthropic's Product Engineering team described Claude Code, an agentic coding tool, as their "first stop" for any programming task, as Anthropic reported on July 24, 2025. The team asked it which files to examine for bug fixes, features or analysis. For bugs in unfamiliar codebases, members asked Claude, "Can you fix this bug? This is the behavior I'm seeing", and then reviewed the proposed solution without having to rely on other engineering teams.